A restaurant manager receives shift-swap requests through a Zoom chat bot and is tired of typing yes or no. She asks her nephew, who maintains the bot, whether she could just click something.

He can add the `actions` component to the Zoom Team Chat message card. The message card reference in the partner-built Zoom plugin, found in Anthropic's knowledge-work-plugins repository, describes it as clickable buttons that trigger webhooks, so a click is something the bot's backend can receive and act on. The component has an `items` array, and each entry defines one button with three properties: `text` is the label she sees, `value` is a string attached to that button, and `style` sets its appearance.

```javascript
{
  "type": "actions",
  "items": [
    { "text": "Approve", "value": "approve", "style": "Primary" },
    { "text": "Reject", "value": "reject", "style": "Danger" }
  ]
}
```